**A permissions mismatch across the MCP tunnel bind mount**

The user who generates certificates and the user who reads them differ in a manually installed Claude Platform MCP tunnel (research preview). You create the files on the host, and `mcp-proxy` accesses them as UID 65532, without root, through the `./data:/data:ro` mount. A host-owned key that lacks world-read permission stays closed to that container. Granting the permission takes one command in the `mcp-tunnel/` directory: `chmod 644 data/tls.key`.